**Does refreshing keep a connection's tokens alive indefinitely?**

No. In the Claude Platform OAuth beta, the clock on a `refresh_token` starts at the code exchange and runs for 1 year at most, however many refreshes happen in between. Shorter limits apply elsewhere: up to 1 hour for an `access_token`, 5 minutes for an authorization code, and 10 minutes for the `request_uri` that the pushed authorization request (PAR) endpoint issues. The code and the `request_uri` each work once. For the actual expiry, an app uses `expires_in` or `refresh_token_expires_in` where the response provides them.